Forty to 60 ranked companies make up the prospect list, and every row carries a named person, a reason to call and a fit-signal-reachability score, with inferred contacts labeled that way. Targeting comes from an ideal customer profile based on paying customers, drawn from QuickBooks, HubSpot or an uploaded CSV and combined with an earlier market read, instead of from an abstract question put to the owner. The skill producing this list is `lead-finder`, run as the second step of grow-pipeline in Anthropic's Small Business plugin.